**Paging through session resources: is `page` a number?**

*I want the second batch. `page=2`?*

No. In the Claude API's beta List Session Resources endpoint for Managed Agents (`GET /v1/sessions/{session_id}/resources`), `page` is an optional string holding an opaque cursor, meaning a token that you pass back as received. You get it from the `next_page` field of the previous response.

Suppose a response ends with:

```json
"next_page": "page_MjAyNS0wNS0xNFQwMDowMDowMFo="
```

Send that string as the `page` query parameter on your next request to fetch the following results. Keep repeating the step with each new cursor. When `next_page` comes back as null, no more results remain and your loop can stop.